**Error codes in Anthropic Ruby SDK 2.15.0 and 2.12.0**

Anthropic Ruby SDK 2.15.0, released 2026-11-30, added `api_key_requester_unconfirmed` as an error code in the Admin API and `user_profile_cleared` as an error code for workspace updates. It also added error codes for cost report size limits. An earlier version, 2.12.0 from 2026-11-20, added the `image_dimensions_too_large` error code.